Prompt caching is the first latency lever for a Claude API application that makes the model read the same long prompt on every call. Static content goes first in the prompt, above the cache breakpoint, which is the point that marks the end of the cached prefix. Anything dynamic above that breakpoint makes the cache read cold. After caching, trim or defer input that the task doesn't use. On a short prompt, the seconds gained can be too small to see, even where the cost saving is large.